Zero Data Retention (ZDR) for Claude Code on Claude for Enterprise is enabled on a per-organization basis. Having it on one organization does not extend it to new organizations created under the same account. Each new organization needs ZDR enabled separately, and the Anthropic account team is the party that does this. Customers should contact that team whenever they add an organization that needs ZDR.